**`set -g mouse on` for Claude Code in tmux**

`set -g mouse on` turns on tmux's mouse mode. Claude Code's fullscreen rendering, a research-preview mode of the CLI, works inside tmux, and this setting lets you scroll Claude Code with the mouse wheel while another tmux pane is active. Add the line to `~/.tmux.conf` and then reload your tmux config:

```bash
set -g mouse on
```